Attribute-based access control (ABAC), in Anthropic's Zero Trust for AI Agents guide, evaluates multiple factors before granting access, such as agent identity, resource sensitivity, requested action, time of day, source location and current risk score. It enables policies like allowing read access to low-sensitivity data while requiring step-up authentication for sensitive records, or permitting routine queries while blocking bulk exports. ABAC policies adapt to circumstances without requiring new roles for every access pattern.